**Why a key you created can't be selected yet**

Creating a key in your company's key management service is only the first half of the job. Anthropic also has to know about it before any workspace can choose it. For Enterprise Frontier Safeguards, which is in beta on Claude Platform, the second half is registration: go to the Data retention page in the Claude Console and add the customer-managed key under **Encryption keys**. After creation and registration, the key becomes selectable for a workspace.